**50 rules, 1,024 characters**

Fifty entries per scope and 1,024 characters per entry are the ceilings an admin works within when pre-approving actions for Claude Tag. The count of 50 applies to each scope, whether that is a Slack channel, a workspace or the whole organization. Both numbers govern the **Auto mode allow rules** list, found under **Sessions** on a scope's **Advanced** tab.